A caller with only `roles/claude.viewer` on Claude Models on Google Cloud (Anthropic managed) receives an HTTP 403 error from both of these routes:

```
POST /v1/messages
POST /v1/messages/count_tokens
```

Each route has its own IAM permission, found in `roles/claude.user` and `roles/claude.admin` but absent from the viewer role. Sending a message through the first route takes `messages.create`, and counting tokens through the second takes `messages.countTokens`.